Claude Platform on AWS and Claude in Microsoft Foundry share the same billing cadence and payment model. Usage, measured in Claude Consumption Units (CCUs), is metered hourly to AWS Marketplace or the Azure Marketplace respectively, and invoices are monthly. Payment is in arrears only, also called postpaid, and neither platform has prepaid credits.